# One year in the life of a chart-created environment key

In a Kubernetes install of self-hosted Claude Managed Agents, the Helm charts create an environment key and keep it in a Secret, where the dispatcher (the process that polls the server for work) reads it. The key is valid for 365 days, and that year has distinct phases.

**More than 60 days left.** The server chart's `helm upgrade` doesn't replace the key yet. You can see the expiry at any time with `kubectl -n cma describe secret cma-environment`.

**60 days left.** The renewal window opens, without a warning in the log. From now on, the server chart's `helm upgrade` stores a new key in the Secret. Run these two commands at least once in this window, from the top directory of the installed release's archive:

```bash
helm upgrade cma-server kubernetes/server/chart --namespace cma-server -f cma-server-values.yaml --wait
kubectl -n cma rollout restart deployment/cma-dispatcher
```

The first command replaces the key, and the second makes the dispatcher read it.

**30 days left.** Each request that uses the key now makes the server log a warning that starts `environment key is within 30 days of expiry`. A team that waits for this line has already spent half of the window.

**Expiry.** Nothing rescues the key along the way. If nobody ran that `helm upgrade` in the window, the Secret still holds the old key.

**Keys outside this timeline.** The charts renew only the key that they created. A key that you created for your own workers is replaced with `cma-server-admin`, the admin CLI at the top of the release archive, using its `mint-key`, `list-keys` and `revoke-key` subcommands.